**I was about to script a deploy step that pushes our Skills to Anthropic so Claude Code can see them. Which endpoint should it hit?**

None, so you can drop that step. Custom Agent Skills in Claude Code are filesystem-based. You create a directory with a `SKILL.md` file inside, place it in `~/.claude/skills/` for personal use or `.claude/skills/` for a project, and Claude discovers and uses it automatically.

The upload you have in mind belongs to a different product. On the Claude API, custom Skills are created and uploaded through the Skills API (the `/v1/skills` endpoints) and then listed by `type` and `skill_id` in `container.skills`, alongside the code execution tool. Claude Code requires no such upload.